# Design note: a spend cap dashboard for Claude Enterprise members

**Goal.** Show every member's caps, using the Claude API's List Effective Spend Limits endpoint (`GET /v1/organizations/spend_limits/effective`, beta organization API). The endpoint supports Claude Enterprise organizations only, so the dashboard does not cover Claude Console organizations.

**Decision 1: request all periods.** The optional `period[]` parameter narrows the report to `"daily"`, `"weekly"` or `"monthly"` limits, with up to 3 items. The dashboard omits it and receives one row for each period in which a member resolves a limit. The reason lies in how `amount` works. It is the effective limit as a non-negative integer decimal string in the currency's minor unit (cents for USD), and `null` means no limit for that row's period only. Each period resolves independently, so a monthly-only view could show a null for someone who has a daily cap.

**Decision 2: group rows within each page.** Pagination is by member, and one member's period rows never split across pages. The dashboard can assemble a member's full card as soon as a page arrives, with no state carried to the next request.

**Decision 3: size buffers by rows.** The `limit` parameter is the maximum number of members per page, from 1 to 1000 with a default of 20. A default page on which each member resolves all three periods holds 60 rows, so comparing the row count with `limit` says nothing about whether more pages exist.

**Decision 4: let the cursor drive the loop.** After each response, the job passes the `next_page` string back as the `page` query parameter without parsing it, because the cursor is opaque. It stops when `next_page` is null.